**One of our environments never got switched before GKE removed the old sandbox API. Can I still move it with a normal chart upgrade?**

No. With self-hosted Claude Managed Agents, once GKE has removed `v1alpha1`, running `helm upgrade` on an unswitched environment's sandbox chart ends in `no matches for kind "SandboxTemplate"`. That chart has to be reinstalled.

Wait until `kubectl api-versions | grep agents.x-k8s.io` no longer lists `v1alpha1`. You also need the requirements of the `v1beta1` move: a server on the latest release, that release's archive with its images pushed, Helm 3 or Helm 4.1.1 or later, cluster administrator rights, and any automated sync turned off. Rehearse on a staging cluster if you can.

The reinstall wipes Helm's history, while sandboxes, volumes, and network policies survive. Plan for an outage, since no session gets a sandbox until the reinstall completes.